Claude-powered artifacts, the AI-powered apps that people build and share inside the Claude app, handle sign-in through accounts that users already have. A person who opens and uses one of these apps authenticates with their existing Claude account. Anthropic's July 25, 2025 announcement adds that no one needs to manage API keys, which covers both the app's creator and the people using it.